**Don't I need to generate and store an API key for each remote MCP server I connect to Claude Code?**

Not with OAuth sign-in. Claude Code has native OAuth support for remote MCP servers, the vendor-run servers that expose tools and resources to it. Anthropic says this support ensures secure connections to your existing accounts. You authenticate to your servers once and Claude Code handles the rest, with no API keys to manage or credentials to store. Anthropic described this OAuth support in its June 18, 2025 announcement of remote MCP support in Claude Code.